**Claude Code says my advisor is less capable than the main model. How do I fix that? Should I just clear it?**

The advisor has to be at least as capable as the session's main model, so you can close the gap from either side. Pick an advisor that ranks higher, or switch the main model to one that ranks lower. Either change works as long as the resulting pair is one Claude Code accepts.

Clearing the advisor isn't required. Claude Code keeps your selection even while it's inactive for the main model, and subagents whose model the advisor can advise keep using it. Leave it set if that's what you want, bearing in mind that those subagents may use more tokens as a result.